A property management firm runs an agent over maintenance requests, one after another. Leila, its developer, notices that by the tenth request the agent still sends every lookup result and full reply from the first nine, though they no longer matter.

Automatic context compaction in the Anthropic Python SDK (0.74.1 or later) removes that load. With `compaction_control` set, crossing the token threshold makes the SDK keep a summary and discard the detailed history. In the November 24, 2025 Claude Cookbook demo, detailed classifications, knowledge base searches and drafted responses were dropped, so work on ticket 5 no longer carried the full tool results from tickets 1-4.

Leila should keep in mind that the agent continues with the summary alone, so earlier detail outside it is gone from the context. For Opus 4.6, Anthropic recommends server-side compaction.